A Claude Code channel server, the MCP server that pushes events into a session, has three jobs:

1. Declare the `claude/channel` capability so that Claude Code registers a notification listener.
2. Emit `notifications/claude/channel` events when something happens.
3. Connect over the stdio transport.

Channels are in research preview, and Team and Enterprise organizations must explicitly enable them.